A release is due this afternoon, and Amina, a mobile developer, wants a complete review as quickly as possible. Her teammate Leo prefers to read one report at a time and respond as he goes.

The `review-pr` command in the PR Review Toolkit plugin supports both ways of launching its review agents. In the sequential approach, agents run one at a time and each report is complete before the next begins. That is easier to understand and act on and is good for interactive review, which suits Leo.

The parallel approach is something the user can request. It launches all agents simultaneously, is faster for a comprehensive review, and returns the results together. Amina asks for it like this:

```
/pr-review-toolkit:review-pr all parallel
```